Following a trend across different time periods and geographic regions is one analytical task, and exploring how entities relate to the available data is another. Both appear as core functions, the third and fourth of four, in the Claude marketplace listing for the Carbon Arc MCP Server, which gives access to proprietary data.